**Q: How do I read a Zoom scope string like `crc:read:room:admin`?**

Split it at the colons. In the Conference Room Connector (CRC) and Contact Center address book tables of the granular scopes reference that ships with the Zoom plugin in Anthropic's knowledge-work-plugins repository, every scope has four parts in a fixed order: a product prefix, an action, a resource and a level. For `crc:read:room:admin`, the prefix is `crc`, the action is `read`, the resource is `room` and the level is `admin`. The Contact Center scope `contact_center:write:address_book:admin` breaks down the same way: prefix `contact_center`, action `write`, resource `address_book`, level `admin`.